`claude plugin update backend-standard` is the first of two steps for manually updating a Claude Code bundle plugin, a plugin that collects others through its `dependencies` array. Run it in a shell:

```bash
claude plugin update backend-standard
```

Then run `/reload-plugins` in an open Claude Code session, which installs the dependencies that the new bundle version added. This is the alternative to turning on auto-update when the marketplace doesn't auto-update by default.